**Office hours transcript: "Which call do I edit?" (Claude Managed Agents, Java SDK)**

**Student:** My agent has to check public release pages. Do I turn the web on when I start the session?

**Tutor:** Start from Anthropic's minimal Java example. It puts the name, the model `claude-opus-5-6`, the system prompt and the toolset on the agent through `AgentCreateParams`. `SessionCreateParams` holds the agent reference, the environment ID, the async tools setting and the title. Web tools are toolset configs, so they go with the agent:

```java
.addConfig(BetaManagedAgentsWebFetchToolConfigParams.builder().enabled(true).build())
.addConfig(BetaManagedAgentsWebSearchToolConfigParams.builder().enabled(true).build())
```

Those lines go on the `BetaManagedAgentsAgentToolset20260401Params` builder. Use `true` only for a tool that the job as described needs. Otherwise both keep `.enabled(false)`.

**Student:** Can a session ever differ from its agent?

**Tutor:** Yes. The `agent_with_overrides` form of `agent` overrides model, system prompt and tools for that one session.

**Student:** Then async tools go on the toolset too?

**Tutor:** No. The example switches them on at session creation:

```java
.asyncTools(BetaManagedAgentsSessionAsyncToolsEnabledParams.builder().build())
```

That call belongs to `SessionCreateParams.builder()`.

**Student:** Agents are versioned. How do I say which version a session uses?

**Tutor:** Take the object that `client.beta().agents().create(...)` returned and read two values from it:

```java
.agent(BetaManagedAgentsAgentParams.builder()
    .id(agent.id())
    .version(agent.version())
    .build())
```

The ID identifies the agent and the version names the specific revision. The agent has to exist before `client.beta().sessions().create(...)` is called.